**How many times do I verify which account is active while a member links Claude? I assumed once, on form submit.**

Twice, for Sign in with Claude (beta). The first check happens when the `POST` form that starts the linking arrives. Put the account's ID in the form, and continue only if it matches the account logged in to this browser's session. Then store the session's account ID on your server along with `state`, `nonce` and the code verifier.

The second check comes before you exchange the code for an ID token. Confirm that the stored account is still the one logged in to this browser's session. If it isn't, or if no one is logged in, redirect to an error page and don't exchange the code.